A sprint ticket at an online auction house reads: "Make Claude write lot descriptions quicker." Sellers wait while the text is produced, and the engineer has heard that the Claude API has a speedier option to switch on.

That option is fast mode, and it comes with conditions to verify before the ticket is estimated. All of them are given at `https://platform.claude.com/docs/en/build-with-claude/fast-mode.md`:

1. Supported models: is the auction house's model on the list, and is it one that needs a beta header?
2. Platform availability: is fast mode offered where the app calls Claude?
3. Access: how does the organization get it?
4. Rate limits: do they fit the busiest listing hours?
5. Incompatibilities: what can't fast mode be combined with, and do the existing requests use any of it?

An unfavorable answer to any of these changes the plan.